A team lead at a help desk suspects Claude's answers would read better if they were shorter, but he isn't sure enough to make it an official rule.

Claude Tag's memory is the place to try it. Memory is the set of notes Claude uses in later threads, and it can hold a rule, only more loosely than channel instructions do. If he tells Claude "keep replies under six lines" in the channel, Claude saves the rule to memory and follows it. Formatting and voice rules like this can live in either place.

Once the rule has settled, it should move to the channel instructions, which Claude reads in every new thread and which outrank memory. He edits them through the Configure link under any Claude reply. Without edit access, he asks whoever manages Claude Tag for the channel to promote the rule.